# Decision Guide: Finding Where Claude Code Usage Goes

Two June 2026 additions to Claude Code describe activity in different places, one in a VS Code dialog and one in telemetry. The right one depends on the question.

**You work in VS Code and want to know what drove recent usage.**
Open the Account & usage dialog with `/usage`. Claude Code 2.1.174 (June 12, 2026) added usage attribution to this dialog. It showed cache misses, long context and subagents, along with breakdowns per skill, per agent, per plugin and per MCP. The view covered either the last 24 hours or the last 7 days. The addition was released for VS Code.

**You suspect that delegated work is a large share.**
Look at the subagent and per-agent figures in that same dialog. Delegation could go deeper after version 2.1.172 (June 10, 2026), which let sub-agents spawn further sub-agents, up to 5 levels deep.

**You collect OTEL metrics and want lines of code by model.**
Use the `claude_code.lines_of_code.count` metric. Version 2.1.172 gave it a `model` attribute.

**You want to find a particular plugin in a marketplace.**
Run `/plugin` and browse the marketplace. Version 2.1.172 added a search bar to the view of a marketplace's plugins.

| Question | Where to look | Added in |
|---|---|---|
| Usage over 24 hours or 7 days | `/usage` in VS Code | 2.1.174 |
| Lines of code by model | `model` attribute on `claude_code.lines_of_code.count` | 2.1.172 |
| A plugin in a marketplace | Search bar in `/plugin` | 2.1.172 |